Hume AI, a voice AI company, chose Claude after evaluating multiple AI models. Anthropic's case study says the decision came down to Claude's vibe and natural conversational abilities. Founder Alan Cowen said, "Claude is very eloquent," and added, "It has a really good personality that people enjoy talking to." The case study ties this judgment to no single version; the one model it names elsewhere is Claude 3.5 Sonnet.